**An empty list at the top of the repository**

Chiara worked with Claude Code inside the `frontend` subfolder of a repository on a remote host. Today she opens an SSH remote session in Claude Desktop, picks the repository's top folder, and runs `/resume` to see her saved sessions. It answers `No Claude Code sessions found in this folder on the host.`, and she fears that her work is gone.

The folder is a likely cause. The `/resume` list covers only the real path of the folder that the user picked, plus that folder's Claude Code worktrees. A session saved for another folder is left out, even when that folder is a subfolder of the one picked. Chiara's session was saved for `frontend`, so she picks that folder and runs `/resume` there.